Ninety days is the window that the commercial-legal plugin in Anthropic's Claude for Legal uses when it lists contracts with cancel-by deadlines, and the command for that list is `/commercial-legal:renewal-tracker`. To follow contract changes from the base agreement through its amendments, a lawyer runs `/commercial-legal:amendment-history`. Routing a contract issue and getting the ask drafted is the purpose of `/commercial-legal:escalation-flagger`.